A logistics startup runs its freight-quoting tool entirely from an AWS account. The team wants an agent that reviews carrier rates on a nightly timetable, keeps its logins somewhere safe and calls back when it finishes. So far they have sketched a cron job, a secrets wrapper and a polling loop.

Claude Managed Agents is available on Claude Platform on AWS, the Anthropic-operated offering that uses AWS for authentication, access control and billing. The team can look at scheduled deployments for the timetable, credential vaults for the logins and webhooks for the callback. The available set also covers agents, environments, sessions, memory stores, multiagent orchestration and self-hosted sandboxes.

Behavior differs from first-party Claude Managed Agents in three areas: reauthentication of autonomous sessions after 6 hours, memory stores in self-hosted sandboxes, and the way self-hosted workers authenticate.